Maintainers, Core Maintainers and Lead Maintainers of the Model Context Protocol (MCP), who together form the MCP Steering Group, should use the same contribution process as external contributors. They are expected to follow that process rather than make direct changes to repositories. MCP gives two reasons for the practice: it provides insight into the intent behind a change, and it creates an opportunity for discussion.